**My colleague says `not_captured` in a Compliance API local session transcript might be hiding a broken customer-managed encryption key. True?**

No. An unusable customer-managed key is the one exception: it produces 503 Service Unavailable, not a `not_captured` record. A separate reason, `cmek_key_revoked`, is reserved for unavailable keys. It is not currently returned because of that 503, but handle it for forward compatibility.

`not_captured` is a `reason` on a `content_unavailable` message and means that no content is available for the turn. It does not prove that nothing was stored. Content that Anthropic's data-handling policies withhold from the Compliance API reports the same reason, and so do individual turns withheld that way in an otherwise captured session. These endpoints serve Claude Enterprise organizations.